An engineering manager is writing a short internal note on what her team's coding assistant will be able to do once it is connected to their session-recording service. She wants the exact names of the operations it exposes so the note matches what developers will see.

The LogRocket plugin for Claude Code provides six tools:

- `list_organizations`
- `list_projects`
- `use_logrocket`
- `find_sessions`
- `watch_sessions`
- `build_metric`

The first two discover the team's LogRocket resources. `use_logrocket` takes broad natural language queries, `find_sessions` filters sessions, `watch_sessions` examines specific sessions, and `build_metric` queries analytics data directly. Her note can add that developers don't have to pick a tool for open-ended questions, since the listing says the plugin routes natural language requests to the right one.